**Can I script workspace setup with the Anthropic Python SDK? I need to make a workspace, fetch it later, change it and see all of them.**

Yes, `client.organization.workspaces` has a method for each of those steps:

- `create(**params)` sends POST /v1/organizations/workspaces and returns a `Workspace`.
- `retrieve(workspace_id)` sends GET /v1/organizations/workspaces/{workspace_id} and returns a `Workspace`.
- `update(workspace_id, **params)` sends POST /v1/organizations/workspaces/{workspace_id} and returns a `Workspace`.
- `list(**params)` sends GET /v1/organizations/workspaces and returns `SyncPage[Workspace]`.

```python
# client is an Anthropic Python SDK client; the params dicts hold request parameters
workspace = client.organization.workspaces.create(**create_params)
workspace = client.organization.workspaces.retrieve(workspace_id)
workspace = client.organization.workspaces.update(workspace_id, **update_params)
workspaces = client.organization.workspaces.list()
```

Creating and updating both use POST. The difference is that the update path ends in the workspace ID.